Better reading of small text on web pages, at the cost of more tokens for wide pages, came to third-party (3P) deployments of Claude Desktop on 2026-12-22 in v19.56994.1. Claude started taking larger pictures of the pages in the built-in browser, and the model provider charges for the extra tokens. The change applies to deployments that have `builtinBrowserEnabled` turned on.